Lusha, once connected to Claude, gives the user access to three kinds of information according to its listing in the Claude marketplace: verified B2B data, contact data and company data. The listing states that this access happens without leaving the chat, so the user asks for the information in the same Claude conversation where the rest of the work is going on.